**What do I put in devcontainer.json to add Claude Code?**

Add the Claude Code CLI feature's reference to the `features` block, with an empty object as its value:

```json
"features": {
    "ghcr.io/anthropics/devcontainer-features/claude-code:1": {}
}
```

The key `ghcr.io/anthropics/devcontainer-features/claude-code:1` identifies the `claude-code` Dev Container Feature from the anthropics/devcontainer-features repository on GitHub. That entry is the example usage given in the feature's own README, and it installs the Claude Code CLI globally in the container. Keep in mind that the feature requires Node.js and npm, so for most setups the README recommends listing the Node.js feature in the same block.